A ski-resort operator in Alberta is rewriting its snow-report agent launcher from Python into Go. The developer needs the right field names for the spending cap, and also hopes to express it in Canadian dollars.

The cap is the session budget of Claude Managed Agents (beta). In Python the `budget` value looks like this:

```python
{
    "type": "limit",
    "max_list_cost": {"amount": "300", "currency": "USD"},
}
```

`type` never varies: it is always `"limit"`. `currency` takes an uppercase ISO-4217 code, and `USD` is the only one supported, so the Canadian figure must be converted to US cents first (`"300"` is $3).

Spelling depends on the SDK language. Go and C# write the cap field `MaxListCost`, alongside `Budget`, `Type`, `Amount` and `Currency`. Java and PHP write it `maxListCost`.